**`run_loop` in a Python program for Claude async tools**

`run_loop` is the function that drives Anthropic's Python example of async tools, which are tools whose final result can arrive after a first, running result. Its body is a `while True` loop. Every pass sends one Messages API request to `claude-opus-5-6`, prints the `text` blocks, inspects `stop_reason` and gathers the `tool_use` blocks that determine the next step. The SDK's tool runner doesn't support async tools, which is why the function calls the API directly.

```python
while True:
    response = client.messages.create(
        model="claude-opus-5-6",
        max_tokens=1024,
        tools=tools,
        messages=messages,
    )
    for block in response.content:
        if block.type == "text":
            print(block.text)
```